`client.Files.Download`, `ReadAsStream()` and `CopyToAsync` form the sequence that saves a Claude API file with the Anthropic C# SDK. The download returns a binary response, `ReadAsStream()` exposes its content as a stream, and `CopyToAsync` copies that content into a destination. The response, the content stream and the file stream are each declared with `using`. Any .NET `Stream` can replace the file stream.

```csharp
using System.IO;
using Anthropic;
using Anthropic.Models.Files;

AnthropicClient client = new();

FileDownloadParams parameters = new() { FileID = "file_id" };
var path = "/home/user/downloads/summary.pdf";

using var response = await client.Files.Download(parameters);
using var contentStream = await response.ReadAsStream();
using var fileStream = File.Open(path, FileMode.Create);
await contentStream.CopyToAsync(fileStream);
```